**The per-request event cap introduced in 0.20.0**

The event cap in self-hosted Claude Managed Agents is 50 events for one request, a limit that version 0.20.0 introduced. A batch of exactly 50 is allowed, while a batch of 51 or more returns a `400` error. Requests of that size worked on 0.18.0, so a client written for the older release may need a change that divides its events among several smaller requests.